**Add > Plugin on a Claude Tag bundle**

**Add**, then **Plugin**, on a bundle's page puts a plugin from a synced marketplace into that Claude Tag bundle. An admin picks each plugin this way, since a plugin isn't in the bundle until it is added. The bundle's plugins apply wherever the bundle applies. Afterward, the bundle's **What's in it** table shows the skills repository and the plugins, and each row's type reads **Repository** or **Plugin**.